The Desktop Steward plugin, according to its listing in the Claude marketplace, gives Claude a set of file and paperwork tasks to carry out through the Desktop Steward app on the user's computer. The listing names five groups of them: tidying and finding files, filling in and signing PDFs, reading bank statements and bills, finding deadlines, and checking messages for scams.